`Example.com` and `example.com/` both work as filter values in Claude Managed Agents, because letter case is disregarded and one trailing slash is ignored. Other deviations from a plain hostname are refused: a scheme as in `https://example.com`, a port as in `example.com:443`, an IP address however it is written, and non-ASCII text that has not been turned into `xn--` Punycode. The 400 error names the list and zero-based index, as in `allowed_domains.0: IP addresses are not supported...`. These format rules govern `allowed_domains` and `blocked_domains` on `web_fetch` and `web_search`.